Qdrant Skills, a plugin that Qdrant made and that is listed in the Claude plugin marketplace, contains agent skills spanning eight areas of work with Qdrant vector search. According to its listing, these are scaling, performance optimization, search quality, monitoring, deployment, model migration, version upgrades and SDK usage. All eight topics concern Qdrant vector search specifically.